Data held in a customer's own storage is not something Anthropic's human review covers. For that reason, `POST /v1/organizations/workspaces` (the Claude API's beta Create Workspace call) won't accept a Workspace that keeps human review on while pointing `safeguards_storage` at External Storage. Both settings sit in `inference_data_privacy`, which needs the `efs-2026-10-01` beta header value. Changing `safeguards_storage` to `internal` resolves the conflict, and so does changing `human_review` to `disabled`, provided Anthropic has approved that for the organization. The conflicting request fails with status 400 and the code `human_review_on_with_external_storage`.